**Compliance API retention model**

Anthropic's Compliance API makes data accessible under a retention model of its own. That model sits outside both the legacy zero data retention (Legacy ZDR) arrangement and the HIPAA readiness arrangement. Retention varies with the kind of data involved. The Activity Feed, one part of the Compliance API, retains its data for 6 years.